**Q: This is my first peer comparison spreadsheet and I'm staring at a blank sheet. Does Anthropic's comps-analysis skill offer a starting layout?**

It does. The comps-analysis skill in anthropics/financial-services gives a "Simple Version" template marked "Start here", filled with sample figures for Microsoft, Alphabet and Amazon. It has three parts:

- A title block with the companies, the as-of date and the units (the sample reads "As of Q4 2024 | All figures in USD Millions").
- Operating Metrics: revenue (LTM, last twelve months), year-over-year growth, gross margin, LTM EBITDA and EBITDA margin.
- Valuation Multiples: market cap, enterprise value (EV), EV/Revenue, EV/EBITDA and P/E.

Both metric blocks end with a blank row followed by Median, 75th percentile and 25th percentile rows.